**Can I use the orchestrator's SCM connector with self-hosted Claude Code? I never see its tunnel open.**

You won't see it open, because the SCM connector isn't available. In Claude Code self-hosted environments (public beta on Team and Enterprise plans), the orchestrator is an optional autoscaling component that starts runners, the processes that execute cloud sessions on your hosts. The SCM connector is an optional part of that orchestrator, and its tunnel is a WebSocket connection to `api.anthropic.com`. Since the connector is unavailable, that WebSocket tunnel doesn't open, so its absence isn't a sign that your network is misconfigured.